**`skills/edgartools/SKILL.md`**

`skills/edgartools/SKILL.md` is the custom Skill in the research-desk workshop of Anthropic's cwc-workshops repository. A Skill is a set of instructions that agents load on demand, and this one serves as the desk's manual for pulling SEC data. It is uploaded once through the Skills API, kept under versions, and attached to the analyst agents. Because the analysts can load it when they need it, they don't have to rediscover the API in every session.